The same Claude model tier, at the same low effort setting, failed an ordinary-workload eval once and passed it later in a measured migration. Between the two probes the prompt had been cleaned. A cost search that accepted the first failure as final would have missed its eventual winner, which was rescued only by a re-probe with the clean prompt. A low score from a cheaper tier can therefore come from what remains in the prompt after a migration from an older model, and that residue is known as prompt cruft.